**Q: I heard the MCP Scientific Computing Interest Group is designing its own unit system and file format. Where do I send a proposal?**

It is not designing either one. Defining scientific data formats or vocabularies is out of scope for the Scientific Computing Interest Group of the Model Context Protocol (MCP) community. Unit systems, file formats and domain ontologies are maintained by existing standards bodies and communities, so a proposal for how one should be designed belongs with those maintainers. What the interest group does cover is interoperability: how MCP should relate to established domain formats, vocabularies and ontologies instead of re-inventing them. A question about how MCP could work alongside a format that your field already uses is in scope.